**My plan: if the credit token is rejected, drop it immediately and resend. Simple. Am I missing a step?**

You may be giving up the credit too early. With fallback credit (a Claude Platform beta, header `fallback-credit-2026-07-01`), a refusal's token gets a retry on another model billed at cache read prices, and there are two ways to use the token before discarding it. Work through three retries, advancing on each 400 error:

1. Continue the partial response, sending the token.
2. Resend the original request, still sending the token.
3. Resend the original request without any token.

Step 3 has an exception that your plan ignores. If server tools ran during the refused response, skip it, because a tokenless retry would execute those tools again.